An auction house's developer is eager to start typing Google Cloud commands so that a Claude-based lot-description writer can run on the firm's own encryption key. His manager asks whether anything must happen at Anthropic's end first.

Three things must, and each applies to the whole organization. Setting up customer-managed encryption keys (CMEK) with Google Cloud KMS assumes that:

- CMEK is turned on for the organization.
- The Compliance API is on.
- Anthropic has approved the organization for Access Transparency.

The third item depends on Anthropic's approval, so the developer cannot complete it alone. All three sit among the prerequisites that come before the key is created in Google Cloud. If the auction house sets CMEK up on Claude Enterprise, there is an extra piece of homework: the admin should know which features turn off or change once CMEK is in use.